To let Claude file Asana tasks and pull project status from channels, an admin saves an Asana connector in Claude Tag. The sequence is **Add**, then **Asana**, then the connect form's fields, then **Connect**, which saves it. All of this happens in Organization settings, under Claude Tag, on the tab named Claude's connectors. Decide on reach before saving, because a service's first credential from that tab goes live across all workspaces and channels immediately.